# Memo to a multi-cloud team: Claude Sonnet 5.6 on Bedrock and Google Cloud

Our desktop-automation agent runs on Amazon Bedrock with Claude Haiku 5.5 and on Google Cloud with Claude Sonnet 4.6. Both deployments are moving to Claude Sonnet 5.6, and each has its own work to do.

**Google Cloud.** We call a regional endpoint on Claude Models on Google Cloud (Google managed). Regional endpoints don't serve Claude Sonnet 5.6, so the client has to point at a global or multi-region endpoint. The same change applies to anyone arriving from Claude Sonnet 4.5, Claude Sonnet 4 or Claude Haiku 4.5.

**Amazon Bedrock.** The agent declares `computer_20251124`, which Bedrock accepts for Claude Haiku 5.5 and Claude Sonnet 5.5. Claude Sonnet 5.6 answers that tool with a 400 error.

**Both clouds.** Computer use is the capability that our agent relies on to act on the desktop. Claude Sonnet 5.6 offers it only through the `computer_toolset_20260801` toolset, and every earlier tool version fails with a 400. The tasks are:

1. Declare the toolset in place of the old tool, and delete the old tool's beta header.
2. Revise the request and the agent loop. One turn can now hold several actions from Claude, so a loop that handles only the first action is incomplete.
3. Delete the `fine-grained-tool-streaming-2025-05-14` beta header wherever it is sent, because it returns a 400 error alongside the toolset.
4. Set `eager_input_streaming: true` on each of our user-defined tools that needs it. This per-tool setting takes the place of the header removed in step 3.

In Python, step 4 for a single tool looks like this:

```python
log_tool = {**log_tool, "eager_input_streaming": True}
```